**Q: How do I get rid of a Plugin for good through the API? I want it gone, old versions included.**

Send `DELETE /v1/organizations/plugins/{plugin_id}`, the Delete Plugin endpoint of the Claude Plugins API. One call removes the Plugin together with every version it holds, so there is no need to clean up versions separately. The result is identical to an administrator deleting that Plugin in claude.ai, and the deletion is permanent.

A few conditions apply. The Plugins API works only for Claude Enterprise organizations, not for Claude Platform (Claude Console) organizations or those with HIPAA readiness enabled. You authenticate with an Admin API key that has the `write:plugins` scope, and the Plugin must be in a `manual` marketplace.